# Code Review: A Shell Script That Fetches a Claude API Invite

A teammate submitted this curl call for Get Invite, the beta organization endpoint of the Claude API that retrieves an invite by ID:

```bash
curl https://api.anthropic.com/v1/organizations/invites/user_01WxYzAbCdEfGhJkMnPqRsTu \
    -H 'Authorization: Bearer $ANTHROPIC_API_KEY'
```

**Comment 1: The ID in the path is the wrong kind.** The last path segment should be the invite's ID. In the example response for this endpoint, the invite object has `type` `"invite"` and its `id` begins with `invite_`, as in `invite_015gWxCN9Hfg2QhZwTK7Mdeu`. The value in the submitted URL begins with `user_`. That prefix matches the `user_id` found inside `created_by`, a nested object whose `type` is `"user_actor"` in the same example. It looks as though the ID was copied from the nested object rather than from the top-level `id`.

**Comment 2: The key is never substituted.** Sending the API key as a bearer token in the `Authorization` header matches the reference example. However, single quotes stop the shell from expanding `$ANTHROPIC_API_KEY`, so the literal variable name would be sent. Use double quotes.

**Comment 3: The missing version header is allowed.** For Get Invite, `anthropic-version` is an optional string header, so this is not a blocker. The reference example sends `anthropic-version: 2026-10-21`, and the revision follows it.

Suggested revision, with the invite's ID stored in `INVITE_ID`:

```bash
curl https://api.anthropic.com/v1/organizations/invites/$INVITE_ID \
    -H 'anthropic-version: 2026-10-21' \
    -H "Authorization: Bearer $ANTHROPIC_API_KEY"
```